**Thinking first can turn a guess into a question**

A tool call arrives with a sensible-looking value that the user never typed. In the Claude API, inferring a reasonable value for a missing required tool parameter is something Claude Sonnet, including Claude Sonnet 5.6, might do in place of asking. The same model might ask for the value, especially when the prompt tells it to think before it outputs a tool request. That instruction doesn't ensure a question, so an inferred value remains possible.